**One of our staff can't log in to Claude for Government. Where would a tenant admin look? Also, is SSO configured in the same spot?**

Go to the **Identity and access** page of the tenant admin portal, where tenant administrators can find out why someone cannot sign in. Single sign-on (SSO) is connected on that page too. It covers two more identity tasks: managing the SCIM provisioning token, and writing the routing rules, which are the rules that place users into organizations within your tenant. So a question about connecting sign-in, the SCIM token, which organization a user lands in, or a failed sign-in starts on **Identity and access**.